**Planning memo: the shortest route to active EFS storage, with no key of our own**

*Scope.* We serve Claude to end customers from a Google Cloud project and are adopting Enterprise Frontier Safeguards (EFS), which is in beta (Preview on Google Cloud). Terraform has created our `us` bucket. We have decided against the optional encryption key.

*What that removes.* No Cloud KMS key ring, key, grants or registration are needed. The data controls call also loses its customer-managed encryption key (`cmek`) argument. Signed in with admin access, we pass the Python SDK only the calling project's number and `storage`:

```python
import anthropic

client = anthropic.Anthropic()
data_controls = client.beta.organization.providers.google.projects.data_controls

data_controls.update(
    "123456789012",
    storage={
        "type": "enabled",
        "buckets": {
            "us": {
                "project_number": "BUCKET_PROJECT_NUMBER",
                "bucket_name": "YOUR_BUCKET_US",
            },
        },
    },
)

print(data_controls.retrieve("123456789012"))
```

*Time to allow.* Anthropic's check of the bucket usually takes about half an hour. We repeat `retrieve` until the status is `active`. If the check fails, we correct whatever the response names and call `update` again.

*Alerting.* Bucket notifications on the `review-cases/` and `review-notices/` prefixes publish to the `efs-cases` Pub/Sub topic whenever a file is added or updated. To turn those messages into alerts, we create a subscription on the topic for our ticketing tool.

*What waits.* Turning EFS on starts only once storage is `active`. At that point we check that Google's data retention and data sharing settings are off for Claude models in every linked project, and after that we enroll the project.